When a Claude Code session is missing the connectors from your claude.ai account, check how that session authenticates. Having a claude.ai subscription is not enough if a different method, such as an Anthropic Console API key or Microsoft Foundry, is the one in use. MCP servers remain available with those providers, but loading requires the subscription to be the active method for claude.ai connectors.